"Why is the spring catalog billed on two lines?" a garden supply company's finance lead asks. The developer's invoice generator prints one line for each row of a Claude cost report grouped by project, and it assumed that one project means one row.

That assumption doesn't always hold in the Usage and Cost Analytics API. A claude.ai project that was upgraded to the new projects experience can be listed under two IDs, so it can have two rows. Reports show `claude_project_id` values rather than names, which hides the relationship. Names come from the Claude Enterprise Analytics API: Get Chat Project Usage for IDs that start with `claude_proj_`, and Get Project Usage for `chan_` IDs, which belong to the new projects experience. The generator should allow for two IDs per upgraded project. Grouping by project is in beta, for Claude Enterprise organizations with access to project tags.